**"Upgrade an existing organization": Claude Team to self-serve Enterprise**

"Upgrade an existing organization" is the option that migrates a Claude Team organization to a self-serve Enterprise plan. The steps are:

1. Open claude.ai/upgrade and click "Get Enterprise plan."
2. Choose "Upgrade an existing organization" and select the Team organization.
3. Add seats for all team members; Enterprise has a 20 seat minimum.
4. Set a per-user spend limit and a starting usage balance for the whole team.
5. Check the payment information.
6. Review the order summary and click "Confirm upgrade."

Migrating this way is not reversible, so confirm that Enterprise is the right fit first.